Because wage, classification and start date have legal and tax consequences, and because undoing a misclassification months later is expensive, no payroll record for a new hire is to be created automatically. The business owner first sees six values and says yes explicitly to each one: legal name, start date, pay rate and basis, classification as employee or contractor and exempt or non-exempt, work location, and pay schedule. Only after that does the handoff go to the `payroll-prep` skill and Gusto. This rule for Claude belongs to hiring-screener, a skill in Anthropic's Small Business plugin.